**Where some Ankra plugin tools send their work**

A user who wants to know which of the Ankra plugin's tools hand work to another model service should read the plugin's README, which, according to the Claude marketplace listing, names them. The listing discloses that certain tools in this Kubernetes plugin do pass work on. The recipient is a model service operated by Ankra AB, which runs it through OpenRouter and Groq, and its name is Ankra AI.